# Lesson: who offers ZDR on Claude, to whom, and why

Certain Claude models require data retention. A company that runs its customers' requests on those models may be able to offer those customers zero data retention (ZDR), and that is the situation the end-customer ZDR process serves. "End customers" means the company's own customers. Three filters decide whether a given request ends up with ZDR.

The first filter is the company. Only some companies can make the offer. A company that finds no terms in Anthropic's Verification Portal asks its account team whether it can offer ZDR, which terms apply and how to accept them; with no account team, the question goes to the Anthropic sales team.

The second consideration is the product. In promptable offerings, the company has to accept the terms and check which end customers are eligible. Where the people using the product can't direct or prompt the model, the company begins by checking whether it needs the terms.

Last comes the customer. On the models the terms cover, ZDR is offered only to eligible business customers. Some end customers won't be eligible, and a user profile does not confer eligibility. An end customer that serves Claude onward to its own customers can receive ZDR for its internal use alone.

The outcome is two groups of requests for the covered models:

| Group | Retention |
| --- | --- |
| Eligible end customers | ZDR |
| End customers who aren't eligible | Standard |

On Claude Platform, Claude Platform on AWS and Claude Models on Google Cloud (Anthropic managed), ZDR applies to a workspace, so one workspace per group is a way to keep them apart.